"Customer support ticket classification system" is the role that Anthropic's example ticket routing prompt assigns to Claude. The prompt opens by stating that role, and after presenting the ticket it directs Claude to analyze the content carefully for the customer's core intent and needs. The two instructions read:

```
You will be acting as a customer support ticket classification system.

Please carefully analyze the above request to determine the customer's core intent and needs. Consider what the customer is asking for or has concerns about.
```

A clearly defined role is one of the key components of this prompt.